The re-ranking prompt template in the Claude Academy course on Claude with Google Cloud's Vertex AI asks Claude to choose among search results. It opens with the task, then puts the question and the candidates in separate tags:

```
You are about to be given a set of documents, along with an id of each.
Your task is to select the {k} most relevant documents to answer the user's question.
Here is the user's question:
<question>
{query_text}
</question>
Here are the documents to select from:
<documents>
{joined_docs}
</documents>
```

`{k}` is the number of documents to select, `{query_text}` is the user's question, and `{joined_docs}` holds the candidates. A JSON response format follows this text.